**Why an agent activity may name no workspace**

Credentials scoped to an organization don't always resolve to a workspace when a request is made. For that reason, Anthropic's Compliance API can report an agent's creation, archiving or deletion without saying which workspace was involved. Code that reads `platform_agent_created`, `platform_agent_archived` or `platform_agent_deleted` records from `GET /v1/compliance/activities` should handle a null or missing workspace. When one is known, it arrives as a tagged ID like `wrkspc_01HX...` in the `workspace_id` field.